A developer told Gareth, a facilities coordinator, that the workshop agenda is "on the MCP server now" and left for a meeting. Gareth has Claude Code open and no idea which command brings the agenda into his message.

What the developer added is an MCP resource, a piece of data that an MCP server offers for people to attach. Attaching one in Claude Code takes a single character: Gareth types `@`, and a menu appears with the MCP server's resources listed next to his files. He picks the spring workshop agenda, Claude Code attaches it to his message, and he adds his request. If the resource was only just added, it requires a new Claude Code session for a server on his computer, or a deployment of the new code for a server running elsewhere.